Requests from batches, Claude Code, the Claude Agent SDK or Claude Managed Agents can't be inspected for attribution in the Claude Console's request list, and neither can anything older than 30 days. For a recent Messages API request on the Claude API, you can open it and see whether an end customer's `uprof_` ID came along. It appears as **User profile** on the **Logs** page (platform.claude.com/messages/logs).